**We've got a little chatbot backend that streams replies and counts tokens first. Which federation scope would you give it?** *It never uploads anything, and I'd rather not over-grant.*

Set the Workload Identity Federation rule's `oauth_scope` to `workspace:inference`. That scope is meant for workloads that only need to call Claude and never manage Files, Skills or other resources. Within the rule's workspace it grants:

- Messages, including streaming and token counting.
- Models.
- The OpenAI-compatible chat endpoint.

Both of your operations fall under Messages, so they're covered. The alternative, `workspace:developer`, opens all non-administrative Claude API endpoints in the workspace, which is more than your backend uses. If the backend later calls something outside `workspace:inference`, such as Skills, that request returns HTTP 403.